The MCP Registry Working Group, part of the Model Context Protocol (MCP) community, owns four things. The first is the registry service itself. The second is the `server.json` schema, the standard format for describing an MCP server. The third is the registry API specification. The fourth is the sub-registry ecosystem, meaning the other registries that further distribute server metadata beyond the official one.